**Q: I keep scratch files in a Code session's worktree that I never add to Git. Are they safe once my pull request merges and the session gets archived?**

Don't count on it. Claude Desktop v19.9903.0 (2026-12-10) changed archiving in Code for third-party (3P) deployments. After a session's pull request merges, archiving by Auto-archive or by Claude deletes the untracked files in that session's worktree in more cases than before. Scratch files that you never added to Git are untracked, so they're at risk. You have two ways to keep them: commit them, or move them out of the worktree. Do either one before the pull request merges, so that the files are safe by the time Auto-archive or Claude archives the session.